**Q: As I understand it, `allowManagedModsOnly` in Claude Code fails closed if policy can't be read. Correct?**

Correct. When the read of managed settings is refused (a hook beneath denies it) or the `sec-default` plugin's hook fails, its `.catch` keeps the person's hooks module out and names the failure in the debug log. A policy that cannot be read therefore keeps every person's mod out at load. A plugin that uses nothing still passes, unless it sits in a dev-mods folder.

This depends on `sec-default` being seated in the plugin chain. Where it is not, there is no such rule and mods load as they do without it. Where managed settings define `prependPlugins`, that list must name `sec-default` for the option to apply.